**Why is `Type` a `JsonElement` in the Anthropic C# SDK v13?**

*`BetaManagedAgentsTextBlockType.Text` is gone and `Type` shows up as `JsonElement`. How widespread is this?*

It covers `required` properties that can hold just one value. In v12 each had an enum with a single member. In v13, the C# version for Claude API version `2026-10-21`, each is a `JsonElement` populated by the constructor, the pattern that `TextBlockParam.Type` already followed. Almost all of the affected properties are `Type` on a class under `Anthropic.Models.Beta`, in these areas: `Agents`, `DeploymentRuns`, `Deployments`, `Dreams`, `Environments`, `MemoryStores`, `Sessions`, `UserProfiles`, and `Vaults`. Optional properties retain their enums.